**Enterprise Admin Console: hooks and status line in Claude Code**

Anthropic's Enterprise Admin Console is where an organization can be managed, and Claude Code applies settings from an organization managed there. Version 2.1.336 of Claude Code, released December 3, 2026, added two items to those applied settings: hooks and a status line. The addition covered hooks that were already saved in the console, not only ones created afterward. Running `claude --version` shows which version is installed.